**Finding a target prioritisation tool for Claude**

Priya leads a small biology group at a start-up that has just picked a disease area to work on. Her team already uses Claude, and she wants to know whether a ready-made add-on exists for the early question of which drug targets deserve attention first.

The Claude marketplace lists a plugin called Open Targets. Its listing describes it as a "drug target discovery and prioritisation platform," which covers both halves of Priya's need: finding candidate targets and deciding how to rank them. The listing adds that the Open Targets Platform integrates publicly available datasets to build and score target-disease associations, meaning links between a potential target and a disease.

To read the entry herself, Priya can open the plugin's page at claude.com/marketplace/plugins/open-targets.